How many tokens does a long message contain? A developer using the Claude API can get the answer ahead of sending the message, and knowing the number in advance helps with managing both costs and rate limits. The count comes from a request to the path shown here, and the feature is named the Token Counting API.

```http
POST /v1/messages/count_tokens
```